To keep the google-cloud-sdk package in Anthropic's TypeScript SDK from producing OpenTelemetry spans and adding trace context headers, a developer can opt out in code. The tracing arrived natively in the client with release 0.1.0 on 2026-10-14, and it creates spans whenever the app has registered a global tracer provider. The opt-out is an option handed to the client, named `openTelemetry` and given the value `false`:

```ts
openTelemetry: false
```

The setting `ANTHROPIC_OPEN_TELEMETRY=false` also turns it off.